Wanting a rationale along with a ticket's category is what triggers the rewrite in one of Anthropic's examples. The user starts with a brief prompt for sorting customer support tickets, in which the placeholder `{{CATEGORY_LIST}}` stands for the categories and `{{TICKET_CONTENT}}` stands for the ticket text. After the request "Please include a rationale for the classification," a longer structured prompt is shown, still using both variables. This is the prompt-improvement example on Anthropic's coding solutions page, claude.com/solutions/coding.